**Blank outline for a preserved-thinking migration report, with notes**

Preserved thinking on the Claude API (Claude Fable 5.2, Claude Mythos 5.2, Claude Fable 5.1, Claude Mythos 5.1, Opus 5.5+, Sonnet 5.5+ and Claude Haiku 5.5) ties each `thinking` block to the system prompt, tools and messages that came before it. A migration finds the edits that break that tie. This outline gives its report a frame:

```text
1. Scope / traffic classes / platform and model / enforcement status / quality bar
2. Baseline
3. Causes found
   Pattern | Site (file:line) | Traffic class | Deliberate? | Conversations affected | First-break turn | Reasoning lost (turns)
   Caption: ranked by reasoning lost
4. Changes
5. Causes measured and decided
6. Reasoning lost by routing
7. Production setting, CI replay, alert
8. Next step / approvals needed
```

Two things here are mandatory: the sequence of the eight parts and the seven columns in part 3. Length, styling and the choice of prose or bullets belong to the author.

Part 1 states the assumptions that every later number depends on. Part 2 holds three measurements from the slice, meaning the set of conversations that were replayed: what share of conversations broke, the first-break turn as both a median and a range, and how much of the slice replayed thinking.

Part 7 records what was set and where. Part 8 requests whatever is still open, for example a budget for more measurement or an eval that has to exist first. If the slice replayed thinking on most turns and nothing was dropped, part 8 simply reads "no changes recommended", which counts as a successful result.